Undoing a group override from a Python script needs two values: the group whose installation setting should go, and the organization-owned plugin that holds it. The group ID is the target and is passed as the first argument, while the plugin ID goes in by keyword. For the Claude Enterprise Plugins API (scope `write:plugins`), the Python SDK method is `client.organization.plugins.installation_settings.remove`, and `plugin_id` can be read from its result.

```python
client = anthropic.Anthropic()

group_id = "rbac_group_01F3xQqQzXyWvUtSrQpOnMlK"

result = client.organization.plugins.installation_settings.remove(
    group_id,
    plugin_id="plugin_01Hq3vX8kZcN2mB7pR4tY9wL",
)

print(result.plugin_id)
```